`### Export files` is the inventory of a plant's exports in the Claude for Manufacturing profile, one row per file. Files are identified in onboarding Step 3 and must be confirmed by the user; inference alone is never accepted. A file dragged into the conversation instead of landing in the export folder gets the cadence **manual**, which works for a run the user starts but cannot be relied on by any scheduled skill. Two example rows show the columns:

```markdown
| File pattern | What it is | System | Cadence | Covers |
|---|---|---|---|---|
| downtime-*.csv | Downtime events with reason codes | MES | daily | prior day |
| cmms_maintenance.csv | Maintenance work orders | CMMS (file) | manual | last 90 days |
```